**Starting a fresh project on Claude Fable 5.2. Anything I should put in every request from day one?**

Include server-side refusal fallbacks. New code that calls `claude-fable-5-2` on the Claude API should carry the `fallbacks` parameter by default, because a refused request otherwise just stops. Three details matter. The parameter goes on the beta messages call, which in the Anthropic PHP SDK is `$client->beta->messages->create()`. The fallback model, the one that takes over after a refusal, is `claude-opus-4-8`. And the feature is in beta, enabled by the header `server-side-fallback-2026-07-01`, which the PHP SDK takes through the `betas` argument. For a provider that lacks server-side fallback support, the retry has to happen on the client instead.